**Should a veterinary intake bot get a fresh prompt?**

The owner of a chain of pet clinics wants her appointment-intake assistant moved from Claude Opus 5.5 to Claude Opus 5.6. Her contractor has quoted two weeks to rewrite every prompt from scratch.

The recommended path on Claude Platform is smaller. Carry the Claude Opus 5.5 prompts over as they are, run them on Claude Opus 5.6, and edit a prompt only where a behavior covered by Anthropic's Claude Opus 5.6 prompting guidance actually shows up. If intake replies start exceeding a word limit, for instance, that prompt gets attention and the rest stay untouched.

One of her prompts, the vaccination-reminder writer, dates from a model older than Claude Opus 5.5. That one takes an extra step: the contractor should first read the Claude Opus 5.5 prompting guidance and bring the prompt in line with it, then check its behavior on Claude Opus 5.6.